Every member of a workspace can use a Skill once it has been uploaded through the Skills API on the Claude API, though sharing differs on Claude Models on Google Cloud (Anthropic managed). Alongside the upload, the organization writes down what the Skill is for, who owns it, and which version it is, in a registry kept internally. These two actions are the deploy stage of the Agent Skills lifecycle.